**Keeping tokens off the command line when adding an MCP server to Claude Code**

An MCP server's JSON can contain tokens, and passing that JSON as an argument puts them on the command line. Since version 2.1.327 (November 17, 2026), Claude Code has had a way around this: pipe the JSON in through stdin and write a single dash after the server name. The command is `claude mcp add-json <name> -`. Run it outside any Claude Code session, because the stdin form isn't offered within one.

```bash
cat server.json | claude mcp add-json <name> -
```